A data analyst leaves long jobs running in Claude Desktop's Auto mode, on her company's 3P deployment through Amazon Bedrock Mantle. She has heard that something changes in February 2027 and wants to know whether her jobs will stall.

It depends on whether the model provider reviews Claude's actions. Until February 16, 2027, at 10 AM Pacific Time (18:00 UTC), Claude Code's built-in safety check covers actions that the provider doesn't review. After that check ends, a session that gets the provider's review behaves just as it did before. An action that needs a review and doesn't receive one either waits for a user's approval or doesn't run.

Her administrator can confirm before the date that the provider reviews actions for each model she can select, and must update her app to Claude Desktop 19.9903.1 or later.